**Four arguments that repeat across a one-call Claude tool exchange**

Asking for a meeting and reporting the calendar result take separate Claude Messages API requests, and the first ring (one tool, one turn) of the tutorial "Build a tool-using agent" configures them identically apart from the conversation. Each uses the same model, the same 1024-token limit and the same tool list. In the Python SDK the shared arguments read:

```python
model="claude-opus-5-6",
max_tokens=1024,
tools=tools,
tool_choice={"type": "auto", "disable_parallel_tool_use": True},
```

The last of the four, `tool_choice`, is therefore present on the follow-up call as well as the opening one.